`CORS requests are not allowed for this Organization` is how a Claude API error message starts when an organization or workspace setting has blocked a request from a browser. CORS refers to the cross-origin request that a browser makes when it calls the API directly. The response is a 401 `authentication_error`, yet the credential is valid. Settings that trigger it include legacy zero data retention (Legacy ZDR) and HIPAA readiness.